**Credential lookup depends on the constructor (Claude on cloud platforms, Rust)**

Automatic discovery of default AWS or Google credentials is not something every cloud platform client in the Claude API Rust SDK does. It happens or not depending on how the client is created. A reviewer reading a pull request that connects a Rust service to Claude on a cloud platform can check one line: a client started from `Client::builder()` never looks for credentials. The lookup takes place only when the code begins with that platform's own `Client::from_env()` or `ClientBuilder::from_env()`, taken from its module in `anthropic::platforms`.